**Drawing primitives used by slack-gif-creator**

slack-gif-creator, Anthropic's skill for Slack GIFs in anthropics/skills, draws graphics from scratch with PIL ImageDraw primitives. It shows four: `ellipse` for circles and ovals, `polygon` for stars, triangles and any other polygon, `line` for lines, and `rectangle` for rectangles. The examples pass `fill`, `outline` and `width` arguments, with the line call taking only `fill` and `width`:

```python
from PIL import ImageDraw

draw = ImageDraw.Draw(frame)
draw.ellipse([x1, y1, x2, y2], fill=(r, g, b), outline=(r, g, b), width=3)
draw.polygon(points, fill=(r, g, b), outline=(r, g, b), width=3)
draw.line([(x1, y1), (x2, y2)], fill=(r, g, b), width=5)
draw.rectangle([x1, y1, x2, y2], fill=(r, g, b), outline=(r, g, b), width=3)
```